A print shop's layout bot clicks through a desktop design program. Its requests declare `computer_20251124` and send the `computer-use-2025-11-24` header, and the owner's developer wants to get off beta software.

The stable option on the Claude API is `computer_toolset_20260801`, which needs no beta header. It is the successor to two beta versions of the computer use tool, which are available on the models listed for them:

- `computer_20251124`, with the header `computer-use-2025-11-24`
- `computer_20250124`, with the header `computer-use-2025-01-24`

Computer use is a client tool, meaning Anthropic defines the schema and the shop's application executes every call. Supported models vary by version, so the developer should check the target model before switching.

If the bot later needs to work in web pages, there is no older line to choose among: `browser_toolset_20260801` is the first version of the browser use tool.